**Recording exceptions to the playbook for a single matter (product-legal plugin)**

Sometimes one client engagement, or matter, needs handling that departs from the practice-level playbook. The illustrations in Anthropic's claude-for-legal product-legal plugin are a client requiring an LoL cap of 24 months rather than the house standard 12, a relationship-preserving tone because the counterparty is a strategic partner, and governing law that must be English rather than Delaware. Such deviations apply to "this matter and only this matter." The matter-workspace skill's `matter.md` template holds them under the heading `## Matter-specific overrides`.